**Q: Back on Claude Opus 4.5 we made the agent post a status line after every three tool calls so users wouldn't think it had stalled. Worth keeping that on Claude Opus 5.6?**

Replace it. During long agentic tasks, Claude Opus 5.6 writes progress updates on its own. That is a change for anyone migrating from Claude Opus 4.6, 4.5 or 4.1.

If your code forces status messages on a schedule, and "after every three tool calls" is exactly that kind of schedule, the recommended approach is to prompt for progress updates instead. Take out the fixed trigger, and use the prompt to ask Claude Opus 5.6 for the progress updates you want users to see.